**Writing a test fixture for a freshly created dream. What goes in `usage` and `model`?**

For a new dream in Claude Managed Agents, the research-preview job that curates an agent's memory store, those two fields look like this in the create response:

```json
{
  "model": { "id": "claude-opus-5-6" },
  "usage": {
    "input_tokens": 0,
    "output_tokens": 0,
    "cache_read_input_tokens": 0,
    "cache_creation_input_tokens": 0
  }
}
```

The `usage` object holds four counters, covering input tokens, output tokens, cache reads and cache creation, and each one begins at 0 while the dream is `pending`. Watch the type of `model`: the Python SDK request passes a plain string such as `model="claude-opus-5-6"`, whereas the resource returns an object with the model name under `id`.